# Troubleshooting MCP servers in Claude Code with environment variables

Claude Code connects to external tools through MCP servers. Each symptom below has an environment variable that addresses it, set in the shell or under `env` in a `settings.json` file.

**A long tool description or a server's instructions exceed the length limit.** Claude Code limits how many characters of MCP tool descriptions and server instructions it sends to the model. The defaults are 4096, and 16384 for the description of a tool that Claude loads through tool search. Set `CLAUDE_CODE_MAX_MCP_DESCRIPTION_LENGTH` (v2.1.280 or later) to change this, and note that your one value replaces both limits. If nothing changes, check the spelling: only a positive whole number in plain digits counts, and anything else leaves the defaults in place.

**A stdio server is picking up variables from my shell.** Stdio MCP servers inherit your shell environment unless `CLAUDE_CODE_MCP_ALLOWLIST_ENV` is `1`. With it set, a server starts with a safe baseline environment plus its own configured `env`.

**A tool call moved to the background after two minutes.** That is the default of `CLAUDE_CODE_MCP_AUTO_BACKGROUND_MS` (v2.1.212 or later), which is 120000 milliseconds. Raise it to keep the call in the foreground longer, or use `0` to turn automatic backgrounding off. In an interactive terminal session, `0` has a second effect: Claude waits for MCP tasks.

**A non-interactive run begins before a slow server has connected.** `CLAUDE_CODE_MCP_STARTUP_WAIT_MS` (v2.1.274 or later) replaces the default first-turn wait for servers that are still connecting with the number of milliseconds you give. Some servers keep a wait of their own whatever the value, and `0` skips the wait for all the others. In a self-hosted environment, the variable changes only how long the wait lasts.